Before any factors are analyzed, six items frame the matter: whether the party is senior or accused, which right is at issue, the jurisdiction, the governing test and statute, the clock status for limitations or laches, and the exhibits reviewed. They make up "Posture and scope", the first section of a memo that continues with Factor analysis, Defenses and thresholds, What cuts which way — summary, Recommended next steps, and Citation verification. The memo is the output of `/ip-legal:infringement-triage` in Anthropic's claude-for-legal repository.